Over several months, a freelance web developer called Priya has piled up a long list of written rules for Claude Code in her project's `CLAUDE.md` file. She suspects that some of them would hold up better as scripts than as prose, but she can't tell which ones.

Anthropic's GitHub repository anthropics/claude-code-playground named an example for this question. The README in its `claude-code/hooks/` directory, which collects Claude Code hook examples (scripts registered through a `settings.json` snippet), listed under "Coming soon": "A hook setup that reads your `CLAUDE.md` and points out rules that would be more reliable as hooks."

That entry was an announcement of a planned addition, so Priya would need to check the directory to learn whether it has appeared. The repository describes its Claude Code setups as team members' personal configurations, shared as-is and not as recommendations.